**`spend_summary` on pending spend limit increase requests**

`spend_summary` is a field on the request objects returned by the Claude API's List Spend Limit Increase Requests endpoint, `GET /v1/organizations/spend_limit_increase_requests`. When a request is pending, this field carries a live summary of spend for the requester, meaning the person who asked for the increase. The live summary is specified for requests in the pending state.